# Worked example: adding and then pausing a registry in the Legal Builder Hub

In the Legal Builder Hub plugin, part of Anthropic's claude-for-legal repository, a watched registry is a GitHub repository or URL that the hub pulls community skills from. This example follows a user who adds one and later wants it gone, using the plugin's `customize` skill.

**Adding.** The user says "add a registry", one of the phrases the skill is written to trigger on, along with "change my [thing]", "update my profile", "edit my config" and "customize". The skill gives Claude a five-part sequence for any edit: show the current value, ask for the new value, explain what changes downstream, confirm, and write it to the config. Here the current value is the list of watched registries. For the downstream explanation, the skill supplies sample wording: "`/registry-browser` will search this registry alongside the existing ones. `/auto-updater` will check it on its next run."

Only this setting is touched. The skill limits Claude to one change at a time and forbids re-asking the whole setup interview, so neighbouring sections stay as they are. Those include the practice profile, which lists the practice areas in scope and is used to recommend community skills, and the installed starter pack, which records the plugins and skills installed through the hub together with their install source.

**Removing.** Later the user asks to remove that registry. A guardrail in the skill says never to delete a section of the profile. Claude's instruction in this case is to offer to mark the registry `[Paused]` and to explain the effect: pausing keeps the install history but stops update checks.